**Calling the Zoom GraphQL API with cURL**

The Zoom GraphQL API, which is in beta, accepts requests from cURL as a POST to `https://api.zoom.us/graphql`. This comes from the GraphQL reference in the rest-api skill of the partner-built Zoom plugin for Claude (anthropics/knowledge-work-plugins). Two headers go with the call: `Authorization: Bearer ${ACCESS_TOKEN}` and `Content-Type: application/json`. The JSON body carries the GraphQL text in a string field named `query`.

```bash
curl -X POST https://api.zoom.us/graphql \
  -H "Authorization: Bearer ${ACCESS_TOKEN}" \
  -H "Content-Type: application/json" \
  -d '{
    "query": "query { users(first: 10) { edges { node { id email } } } }"
  }'
```